**`organization_id` errors on Get Connector Request**

The `organization_id` query parameter of the Claude API's Get Connector Request endpoint selects a child organization to read, for a `read:compliance_org_data` or `read:org_audit` key created for all of a parent's linked organizations. A value that is neither a UUID nor an `org_`-prefixed ID returns a 400. A 404 is returned when the named organization is not a child of the key's parent, or when the Connectors API is not available there. The Connectors API is in beta and offered to Claude Enterprise organizations only.